**dd-checklist: status tracking table**

The dd-checklist skill in Anthropic's anthropics/financial-services repository (private-equity plugin) tracks every diligence item in a six-column table. Its example, where QoE means quality of earnings, looks like this:

| Item | Workstream | Priority | Status | Owner | Notes |
|---|---|---|---|---|---|
| QoE report | Financial | P0 | Pending | | |
| Customer interviews | Commercial | P0 | In Progress | | 3 of 10 complete |

The status options it lists are Not Started → Requested → Received → In Review → Complete → Red Flag.